Rate limits for a Claude API organization are reported per group, where a group is either a family of models or a category of API surface. The Message Batches API is one such category, and the web search tool is another. To see the limiter values that govern a given group, look for its entry in the list returned by the beta endpoint `GET /v1/organizations/rate_limits` (List Organization Rate Limits), which returns one entry for each group.